**Q: I figured saving to SharePoint from Claude Desktop on 3P only works through Anthropic's hosted connector. We host our own server, so are we out of luck?**

There are two routes, both in Claude Desktop 20.10192.0 or later with `mcpFileUploadsEnabled` set to `true`. Claude can save files to OneDrive and SharePoint through the remote Microsoft 365 connector that Anthropic hosts, or through a server your organization hosts with Anthropic's `sharepoint_upload_file` or `sharepoint_update_file` tool. The server must be in `managedMcpServers`, and each file can be up to 10 MB.

Where the key is already `true`, this starts as soon as a device updates. The key does nothing in a HIPAA-ready organization on the Enterprise Admin Console or in Code sessions on an SSH host, and Code sessions in WSL need 20.24353.0 or later.